The lead-finder skill in Anthropic's Small Business plugin gives Claude two acceptable ways to fill the "Why now" field, the reason to call a prospect. The first is a specific event with its origin cited:

```
Why now: Filed a permit for a 7th building on Mar 14 (county records)
```

The second is an honest statement that nothing turned up:

```
Why now: No specific trigger found — strong fit, cold approach
```

The skill sums up the rule this way: "A row with no signal is fine. A row with a fictional one is not."